**`thread.append(...)` and refusals**

`thread.append(...)` adds messages to the SDK thread helper for Claude API message threads (beta) without sending them. C# and Go spell it `thread.Append(...)`, and PHP uses `$thread->append(...)`. After a response with `stop_reason: "refusal"`, appended messages stay staged, as do messages given when the helper was created. The next turn includes them in a new create request. You can send a rephrased message on that turn. If one of the staged messages led to the refusal, start a new thread from the helper's params (`thread.params` in Python) and leave that message out.